The "unambiguous success criteria" check in Anthropic's eval-audit-and-sweep skill asks whether two independent domain experts, shown the same model output, would agree on pass vs. fail. When the criteria admit reasonable disagreement, as in "write a *good* summary," scores reflect grader opinion as much as model capability. The skill names a dual failure mode. An under-specified task has no clear success criterion or leaves a required output, filename, format or target unstated. An over-specified task is effectively a step-by-step recipe that leaves nothing for the model to decide.